Developers starting a new integration with the Claude API should avoid one option when creating a Developer API key in the Claude Console. Under **Linked account**, the setting that says who the key acts as, that option is **Not linked**. Selecting it yields a legacy workspace key, a key type that is not meant for new integrations.